**A slower, costlier indexing job**

Ravi, an engineering manager, notices that the job which loads reports into his team's search system now runs longer and costs more. A developer explains that, before storing each passage, the job asks Claude to write a short note on where that passage sits in its report. Ravi asks whether this is expected and whether to keep it.

The developer has added contextual retrieval to the team's RAG (retrieval-augmented generation) pipeline, and the overhead is a known trade-off. Contextualizing chunks means making additional API calls to Claude, which adds both processing time and cost. In exchange, the technique can significantly improve retrieval accuracy for complex documents where context matters. Ravi's reports are full of sections that refer to one another, which is the kind of material where that gain can appear, so he weighs it against the added expense.